"I signed in to the company from my terminal, so why do I still need cloud credentials?" a new hire asks Mei, the platform administrator at a retail chain.

Signing in to the organization from Claude Code tells it where to send model requests, namely the provider or gateway on the Enterprise Admin Console's **Connection** page. That sign-in doesn't give the developer access to the provider. What grants access depends on the connection:

- With a gateway, or an Amazon Bedrock proxy that uses Identity provider sign-in (OIDC), each developer must be able to sign in to the gateway or proxy.
- With in-app Google, Workforce Identity, or Entra ID sign-in, the administrator must prepare that sign-in to the cloud provider.
- With any other cloud provider connection, each developer needs cloud credentials.

Mei's company falls in the third case, so the new hire needs cloud credentials.